**Why MCP servers check the state that clients return**

Altered server behavior, bypassed authorization checks and corrupted server logic are the three outcomes that a malicious or compromised client could pursue by tampering with state it carries for a Model Context Protocol (MCP) server. The opening exists because the server hands its context to the client and receives it again on the retry. In the Multi Round-Trip Requests (MRTR) pattern of specification version 2026-07-28, that context is the `requestState` field, and validating it is a MUST-level requirement for servers.